DCF Analysis, the discounted cash flow part of the report assembled in Task 5 of Anthropic's initiating-coverage skill, contains two charts and two tables alongside text from Task 3. The charts are `task4_charts/chart_28_dcf_sensitivity_heatmap.png`, marked mandatory, and `task4_charts/chart_29_dcf_waterfall.png`. The DCF Key Assumptions table comes from the model's DCF tab and lists Assumption, Value and Source. The DCF Sensitivity Matrix places WACC (weighted average cost of capital) values as rows and terminal growth as columns, showing valuation at the different combinations.